Halfway through tidying a newsroom's claude.ai workspace, a script got an error while removing the election desk's heavily used project. Its author logged "failed, nothing changed" and planned to save a few session transcripts the next morning before trying again.

That plan can lose data. With the Compliance API, deleting a project in the new projects experience that has many sessions can take several Delete project calls. A 503 with no error code, or a 429, can arrive after some of the project's sessions are already deleted, and those sessions stay deleted.

Export the sessions, the attachments and the owner's chats before the first call. After a 503 or 429, log the project as possibly partly deleted and repeat the call: with backoff for the 503, and after at least `retry-after` seconds for the 429. Do not repeat it if the response carries `x-should-retry: false`. This applies to Claude Enterprise organizations.